The 3-statement-model skill, part of the model-builder agent plugin in Anthropic's financial-services GitHub repository, has Claude run four cross-statement integrity checks once the individual sheets have been validated. Each result must be zero. Balance sheet balance is Assets − Liabilities − Equity. The cash tie-out is cash flow statement (CF) Ending Cash − balance sheet (BS) Cash. The net income link is income statement (IS) Net Income − CF Starting Net Income. Retained earnings (RE) is Prior RE + Net Income − Dividends − BS Ending RE, adjusted for stock-based compensation (SBC) or other items as needed.